**Q: If I drop a `denyWrite` entry from my srt config on Windows, the next session can write to that subfolder of my project, yes?**

Not if the project is a kept root. On Windows (alpha), Anthropic Sandbox Runtime (srt) leaves the write grant on an `allowWrite` root in place between sessions, and the `denyRead` and `denyWrite` entries beneath that root are kept along with it. Later sessions can add to those denies but do not remove them, so deleting the entry from the config does not lift it.

A second rule applies to these roots as well: sandboxed programs cannot change the permissions of the files they create under a kept root.